**Can I still get extra-long batch responses on the newest Sonnet?**

*We generate very long reports in batch requests on Claude Sonnet 5.5 with the `output-300k-2026-03-24` header. I figured beta headers carry forward to later models, including Claude Sonnet 5.6.*

This one doesn't. On Claude Sonnet 5.5, the `output-300k-2026-03-24` beta header raises the output limit for batch requests. Claude Sonnet 5.6 doesn't offer extended batch output, and the header has no effect there. A Claude Sonnet 5.6 request whose `max_tokens` exceeds the standard limit returns an error, header or not. Lower that value so batch output stays within the standard limit. The field is `maxTokens` in the Java and PHP SDKs and `MaxTokens` in C# and Go.